**Removing the skills without losing the tools**

An internal MCP server at Gustavo's manufacturing firm gives Claude Code tools that engineers rely on daily, and it also ships skills that he would rather leave unused. His first idea as administrator was to block the whole server, which would take the tools away too.

The managed Boolean setting `disableDirectMcpSkills` is the narrower choice. He deploys it in `managed-settings.json`:

```json
{
  "disableDirectMcpSkills": true
}
```

A `true` turns off skills from MCP servers other than claude.ai connectors. The servers keep their tools, and claude.ai connectors keep their skills, since an Owner governs those with the **Skills over MCP** switch in **Organization settings > Connectors**.

The value is also sticky across policy sources. If any admin source sets `true`, the skills stay off, even when another source says `false`.